The runbook for a brewery's tasting-note generator has a blank where the credential for hand-made HTTP calls should go. Its author planned to write a fixed value there for everyone to copy.

Claude Models on Google Cloud (Anthropic managed) expects a Google access token in the `Authorization: Bearer` header. The token comes from Application Default Credentials (ADC), Google's way of finding the caller's credentials. Where the gcloud CLI is installed, one command prints it:

```bash
gcloud auth application-default print-access-token
```

These tokens are short-lived, so a value saved in a runbook is the wrong thing to keep. The runbook should hold the command instead, and each person generates a new token at the moment of the call. For local development, running `gcloud auth application-default login` beforehand sets up ADC.